**`AADSTS50194` multi-tenant required**

`AADSTS50194` is a sign-in error, described as multi-tenant required, that can show up during setup of the remote Microsoft 365 connector for Claude Desktop on 3P. Its cause is a configuration with no Tenant ID. The fix is to add the Tenant ID to the connector's configuration. The Directory (tenant) ID is shown in **Entra admin center → Overview**, and the `m365` entry in `managedMcpServers` carries it in the `oauth` object, with the placeholder replaced by the real value:

```json
"tenantId": "DIRECTORY_TENANT_ID"
```